A freelance translator has a messy folder of client files and now and then needs a short report pulled together. She wants an assistant that does these small jobs for her, and she wants to know what it would cost.

Claude Cowork, which works across a user's files and tools to finish tasks, is included in the Pro plan. Pro costs $17 per month with the annual subscription discount, billed as $200 up front, or $20 if billed monthly. Anthropic describes Pro as suited to quick tasks like organizing a folder or pulling together a short report, which matches her work.

One caution applies: Cowork consumes usage limits faster than Chat does, and Anthropic suggests upgrading for heavy usage. Usage limits apply, the prices exclude applicable tax, and prices and plans can change at Anthropic's discretion.